Halfway through connecting a bakery chain's Claude account, an inventory-forecasting app hit a network timeout. A retry returned `invalid_grant`, a check shows the chain as linked, and the app never received the credentials in the lost response.

The app uses Linked billing, a beta Claude Platform feature whose customer approval creates a connection for billing Claude API requests to that customer's organization. It asked for the `billing:attribution` scope alone, so a second approval solves the problem. The developer sends the chain to approve again with the same scope. The code exchange after that approval returns the same connection ID and a new access token, which the app stores.

This route is specific to that scope. On a connection scoped `billing:attribution offline_access`, approving the same scopes again returns `invalid_grant` and leaves the connection as it was. New OAuth tokens then require unlinking the customer and having them link again.